Somewhere around the twelfth paper in a literature review, it gets difficult to keep the whole debate in one's head, even when every individual paper was clear. Who is extending whose work, who is contradicting whom, and what assumptions does each side leave unexamined? For this situation, a reader can attach the papers and ask Claude to draw an inline literature map, which lays out clusters of papers by argument and marks the disagreements between them.